# How to Set Up Ports and the OAuth Install for a Two-Client Zoom Rivet App

These steps follow the Zoom Rivet multi-client pattern in the Zoom plugin's rivet-sdk skill, part of Anthropic's knowledge-work-plugins repository. The pattern runs a `ChatbotClient` for slash commands and a `TeamChatClient` for Team Chat API lookups, each listening on a port of its own.

**1. Read one port per client.** Take each number from its environment variable. The example falls back to 4001 for the chatbot and 4002 for Team Chat:

```javascript
const CHATBOT_PORT = Number(process.env.RIVET_CHATBOT_PORT || 4001);
const TEAMCHAT_PORT = Number(process.env.RIVET_TEAMCHAT_PORT || 4002);
```

**2. Pass each constant as the `port` option.** The `ChatbotClient` gets `port: CHATBOT_PORT`, and the `TeamChatClient` gets `port: TEAMCHAT_PORT`.

**3. Add installer options to the Team Chat client only.** In the example, `TeamChatClient` takes an `installerOptions` object with two fields, while `ChatbotClient` is built without one:

```javascript
installerOptions: {
  redirectUri: process.env.RIVET_REDIRECT_URI,
  stateStore: process.env.RIVET_STATE_STORE_SECRET,
},
port: TEAMCHAT_PORT,
```

**4. Point chatbot events at the chatbot's port.** The pattern's operational notes say to subscribe them to the `CHATBOT_PORT` endpoint, which is on port 4001 when `RIVET_CHATBOT_PORT` is unset.

**5. Run the Team Chat OAuth install on the other port.** Complete that flow against `TEAMCHAT_PORT`, which is 4002 when `RIVET_TEAMCHAT_PORT` is unset.

**6. Record both ports.** The final note reads: "Keep ports unique and explicit in documentation and deployment configs." If either variable is overridden, check that the two values still differ, and write both numbers down in the docs and the deployment configuration.